A business school lecturer needs a plain image to show students why fixed automation differs from an adaptive agent, and what that difference means for competition.

Kay Zhu, co-founder and CTO of Genspark, offered one about his company's old workflow architecture. "The old way was running on a rail," he said. "If everything goes well, the train runs very fast. But if something goes wrong, the train gets flipped." He described the Super Agent, Genspark's Claude-driven replacement, as "more like an experienced driver with a GPS and a goal in mind," one that finds a way out when detours or obstacles appear.

Anthropic's customer story says that this shift changes what a startup competes on. In Zhu's view, "Nobody really has a moat anymore. The moat is execution speed." A moat here is a lasting advantage over rivals.